**Q: Hi! I expected a shared secret to check these Claude Managed Agents grants with, like HS256 tokens I've handled before. How do I validate the JWT header and signature?**

HMAC is ruled out here. With workload authorization grants (beta, available by request), you verify the signature using the issuer's key that the header's `kid` identifies. The grant's `alg` must equal that key's `alg`, which is currently `ES256`. Never accept `none` or an HMAC algorithm.

Also check that the `typ` header is `oauth-wag+jwt`. A decoded header looks like this:

```json
{
  "alg": "ES256",
  "typ": "oauth-wag+jwt",
  "kid": "key-..."
}
```

These signature and type checks are two of the ten that your authorization server runs before issuing an access token.